Accuracy, traceability, interpretability and data provenance are the four areas where the bar in life sciences is extremely high, in the view of one CEO whose company builds AI agents for that industry. She gave this as the context for choosing Claude, citing "deep alignment around reliable and responsible AI" as what drew the company to it. The speaker, quoted in an Anthropic case study, is Fatima Sabar of Bluenote.